**The solvable path in the SRE agent breakout**

The checkout incident in the SRE agent breakout of Anthropic's `agent-sdk-workshop` is designed to be solvable. Its intended path runs deploy → error spike → runbook RB-001 → rollback recommendation. What the exercise tests is the participant's system prompt: a prompt either gets the agent to find that path and commit to it, or leaves the agent hedging with "could be many things."